**How an organization can restrict Remote Control in Claude Code**

An organization can block Claude Code Remote Control or require enrolled devices for it. A block appears as `Remote Control was turned off by your organization's policy` or `Remote Control is disabled by your organization's policy`. The device requirement is called Trusted Devices, and an unenrolled device gets `Your organization requires Trusted Devices for Remote Control, but this device is not enrolled`. A related message asks the user to begin a fresh session with `/remote-control`; it reads `Trusted devices now required — run /remote-control to start a new session`.